**`origin.kind` and `origin.subkind` on `SDKResultMessage`**

`origin.kind` on an `SDKResultMessage` lets a TypeScript Agent SDK app detect a task-notification turn: the value equals `"task-notification"` for such a turn. The neighboring field, `origin.subkind`, shows what raised the notification, and `scheduled-trigger` is one subkind. Both checks are made on the result message.

```typescript
function inspect(result: SDKResultMessage) {
  if (result.origin?.kind === "task-notification") {
    console.log(result.origin.subkind);
  }
}
```